Tomás has just finished setting spend caps for his university press's Claude Enterprise rollout, and his director asks what the ongoing plan for cost is. He has ceilings in place but no answer about what happens month to month.

What he needs to write down is a spend-governance posture. It covers three things: where the defaults sit (the default model and the effort caps, which limit the effort level a role can use), how often spend is reviewed, and what happens before a cap moves. There is no menu of options to pick from, because the decision is a matter of judgment. Two calls settle it. The first is the review frequency. The second is whether any group's spend needs a review of its own on top of the organization-wide one. Once Tomás has answered both and recorded his defaults, he has the plan his director asked for.